Ingrid founded a small recruitment agency and set up visitor tracking months ago, then forgot about it. She now wants Claude to help with leads but cannot remember whether she finished the configuration or ever described the customers she is after.

The `a-getting-started` skill in the Leadfeeder plugin for Claude is a one-time setup and readiness check that settles this. It confirms that the account is configured. It checks that ICPs exist, meaning the ideal customer profiles that visitors are measured against. It verifies that website visitors are actually being tracked, and then it runs a sample. Ingrid starts it by typing "Set up my Leadfeeder brief" after installing the plugin and signing in with her own Leadfeeder account. The readiness check takes 30 seconds.